**Q: I'm deciding which parts to include in an AI policy drafted with the policy-starter skill from Anthropic's claude-for-legal repo. What would I get from the data part and the training part?**

In the scope checklist of this ai-governance-legal plugin skill, Data handling is item 5. It covers where confidential, client or privileged data can go, along with data residency, vendor retention terms and the training-on-data posture. Training and certification, item 6, deals with training people: who has to take training, on what cadence, and what the consequences are for non-completion. For a firm or in-house legal team that has never had a policy, the skill's default starter pack includes Data handling and leaves Training and certification out of v1.